**`system`, `tools`, and `messages` on a resumed conversation**

`system`, `tools`, and the earlier entries of `messages` must hold their previous values when a saved Claude API conversation continues on a model with preserved thinking, such as Claude Haiku 5.5 or Claude Opus 5.6. The API treats the resumption as an ordinary next request. A changed value can invalidate the thinking after it, so the request fails the prefix check and can get a 400 error. Save both what was sent and what was received, then send back exactly that.